`accessed_at` holds the time at which Anthropic personnel accessed content, and it is the field to read for that purpose on an Access Transparency `anthropic_access` event. `created_at` is a different moment: when Anthropic recorded the event. Both are RFC 3339 strings. The access time might precede the activity's appearance in the Compliance API Activity Feed. Visibility usually follows shortly after `created_at`, but it can lag.

```json
"created_at": "2026-06-08T17:12:09.812446Z",
"accessed_at": "2026-06-08T17:12:06.478035Z"
```